**`rbacGroups.set` for Claude Code managed settings (Anthropic TypeScript SDK, beta)**

`client.beta.organization.claudeCode.managedSettings.rbacGroups.set` writes the Claude Code managed settings for a single RBAC (role-based access control) group. It takes the group's ID first and a params object second, sends POST /v1/organizations/claude_code/managed_settings/rbac_groups/{rbac_group_id}, and returns `BetaClaudeCodeRBACGroupManagedSettings`. This beta resource in the Anthropic TypeScript SDK has no `create` or `update` method, so `set` is its write method.

```typescript
const settings = await client.beta.organization.claudeCode.managedSettings.rbacGroups.set(
  rbacGroupID,
  { ...params },
);
```